**Q: Does `/call-summary` in Claude need a full transcript? I usually just have scribbled notes, and I figured all it gives back is a recap anyway.**

Notes are enough, and you get more than a recap. `/call-summary` is a skill, meaning a saved set of instructions for one task, that comes with the Sales plugin for Claude. It accepts either a call transcript or call notes and turns them into three things: a draft follow-up email for the customer, an internal chat summary, and proposed CRM updates. The email is a draft and the CRM changes are proposals, so you have material to review. Once the plugin is added, type `/call-summary` in any chat to use it.